**How a Compose upgrade can start with an empty database**

An upgraded Docker Compose stack for self-hosted Claude Managed Agents comes up with an empty database if `.env` has a wrong volume name, or has `CMA_PG_USER` alone. Typing in that variable to silence `required variable CMA_PG_USER is missing a value` is therefore the wrong response. The message signals that database and volume names were not recorded, and the tool that writes them is `keep-names.sh`. Manual entries are appropriate only when that script's own error requests them.